Writing onboarding notes for six new hires, a team lead named Darnell wants a short checklist so that Claude Code catches type errors in everyone's terminal sessions. He isn't sure what has to come first.

The feature is a code intelligence plugin, which links Claude Code to a language server for one language. Setup has three steps, in this order:

1. Install the language server binary on the machine.
2. Install the plugin from Anthropic's official plugin marketplace.
3. Confirm that the server starts.

Both pieces are needed, because the plugin only tells Claude Code which command starts the server and which file extensions it handles. For a TypeScript team, step 1 is `npm install -g typescript-language-server typescript`, step 2 is `/plugin install typescript-lsp@claude-plugins-official` at the Claude Code prompt, and step 3 is asking Claude to introduce a type error and then fix it.